**Q: Where can I slip a short note to the model partway through a long chat without paying to re-cache everything?**

Put it after the content that is already cached. Anthropic checked two such places on October 20, 2026, on the Claude Messages API with Claude Fable 5.1, Claude Opus 5.5, Claude Sonnet 5.5, and Claude Haiku 5.5, using the 5-minute prompt cache and a conversation of about 101,000 tokens:

- a 25-token system message sent mid-conversation
- a 25-token status line at the end of the newest user turn

Either way, the request read all 101,000 tokens from the cache and wrote only the added text. Placing those same 25 tokens in the system prompt, at its front or its end, read nothing and rewrote the full 101,000 tokens.